**Q: How can I follow along while the Long-Horizon Coding Agent Demo is building something, and how will I know when there's a result to look at?**

Watch the `agent-runtime` branch. The demo in anthropics/riv2025-long-horizon-coding-agent-demo tracks the agent's progress through commits pushed to that branch, so its history shows the work as it advances. When the agent finishes, the `agent-complete` label is added, a label whose description reads "Agent has completed this issue." The final step belongs to the deploy preview workflow, which builds the app and deploys it to CloudFront. The CloudFront domain for previews is stored in the GitHub Actions variable `PREVIEWS_CDN_DOMAIN`.